Tax season has arrived, and a freelance photographer is gathering last year's paperwork. He remembers putting money into his charitable account several times and sending gifts to an animal shelter, but he has no tidy record of either.

His account is with Daffy, a donor-advised fund, so the Daffy MCP plugin can show his giving history inside Claude. The plugin's Claude marketplace listing says that a user can pull up donations by year or by charity, review contributions, and export a fund statement as CSV for tax time. The photographer can ask Claude for last year's donations, then for only those that went to the shelter. He can review his contributions next, which matter because Daffy says the tax deduction comes when a member contributes. A final request exports the fund statement as a CSV file.